Every time Hana opens a new chat, she retypes the same paragraph about her zebrafish model. On Fridays she scrolls through journal listings by hand, and when a new AI model is announced she has no idea whether it would help her.

AI Fluency for Scientists, the beta course on Claude Academy, has learners build three things that address these chores. The first is a workspace where Claude already knows their research, so they can stop explaining it. The second is an agent that finds new papers in their field and reports to them every week. The third is a five-task benchmark that shows whether a new model is better at their own work. Hana would build all three over the course's 40 lessons.